**Q: To get fixes after an attack surface analysis, I point the Claude Security plugin's "Suggest patches" option at the results folder, don't I?**

No. In the Claude Security plugin for Claude Code, "Suggest patches" does not take an attack surface analysis folder, because the analysis writes its own patches. You'll find them in `attack-surface-patches/`, with `PATCHES.md` serving as the index. That index tells you which patches are ready, which are set aside and the reason for each, and which may clash. Start with `PATCHES.md` to see the state of each patch, and bear in mind that no patch has been tested, so each needs reading before you apply it.